Hundreds of independent restaurants log in to one vendor's white-label ordering assistant, which runs on Claude. The vendor's developer would like a record of Anthropic staff viewing that traffic and drafts a one-line email asking to have it switched on.

The record is Access Transparency, which delivers `anthropic_access` events through the Compliance API Activity Feed. The vendor is a platform that serves Claude to its own end users, and Access Transparency is not available on request for platform deployments. Attaching a customer-managed encryption key (CMEK) can turn it on, though. A platform that offers Enterprise Frontier Safeguards to its customers follows separate guidance instead, which covers when and where Access Transparency turns on.

The email should still go to the vendor's Anthropic account representative, rewritten to describe the use case and ask which route applies.